**Key scheme of `RedisSessionStore`**

`RedisSessionStore`, the reference Redis adapter for session transcripts in the Claude Agent SDK for TypeScript, writes four kinds of key. One list holds the main transcript entries, each stored as JSON. A second kind of list holds subagent transcript entries under a subpath. A set records the subpaths that exist under a session, and a sorted set (zset) maps each session ID to its mtime in milliseconds. The adapter is example code, not maintained for production.

```
{prefix}:{projectKey}:{sessionId}             list
{prefix}:{projectKey}:{sessionId}:{subpath}   list
{prefix}:{projectKey}:{sessionId}:__subkeys   set
{prefix}:{projectKey}:__sessions              zset
```